Jonas, a freelance Python developer, is wiring up a recipe assistant for a catering business. The menus are exposed as resources on a Model Context Protocol (MCP) server, meaning data his application can include directly in prompts to Claude. He knows the address of each menu but has no method for fetching one.

His MCP client needs an async `read_resource` function. It takes a URI that identifies which resource to fetch:

```python
from pydantic import AnyUrl

async def read_resource(self, uri: str) -> Any:
    result = await self.session().read_resource(AnyUrl(uri))
    resource = result.contents[0]
```

The function wraps the URI string in `AnyUrl`, awaits the session's `read_resource` call and takes the first element of the `contents` list in the response. That element holds the resource data and its MIME type, which Jonas uses next to parse the content before returning it.